**What the Zoom user type values 1, 2, 3 and 99 mean**

Whether a new Zoom user can host meetings depends on a numeric user type, as described in the partner-built Zoom plugin's guide to creating a user and then a meeting. Value 99 carries no license and cannot host; its name is None. Value 1 is a free user with limited hosting, called Basic. Two values can host: 3, for an on-premise deployment, is On-prem, and 2, for a paid license, is Licensed. The guide's complete example passes `type: 2` to create a Licensed user.